**We have three Google Cloud projects that will call Claude. I figured enabling the services in our main project covers all of them, since billing is shared.**

Each project needs its own enablement. For Claude Models on Google Cloud (Anthropic managed), every calling project must have two services turned on by someone with permission to enable services on that project:

- `claude.googleapis.com` serves the API and defines the IAM permissions. Without it, calls from the project fail.
- `anthropic-managed-claude.cloudpartnerservices.goog` is the Marketplace service that ties the project's usage to your subscription.

That means enabling the pair three times, once in each project. It's a one-time action per project, so you won't have to repeat it afterward. Each added project also goes through the remaining setup steps: the Anthropic organization and the Claude Console.